# Worked example: a code-reviewer subagent for Claude Code

A developer wants code changes checked for quality and security, and wants the reviewer unable to alter the code. Anthropic's guide "Skills explained" (March 5, 2026) answers this case with a subagent.

**The tool.** A subagent is a specialized AI assistant that has its own context window, a custom system prompt and specific tool permissions. Subagents are available in Claude Code and the Claude Agent SDK. Each one handles a discrete task independently and returns its results to the main agent.

**The configuration.** Every subagent runs under its own configuration, in which the developer defines what it does, how it approaches problems and which tools it can access. For the code-reviewer subagent, Anthropic's example sets the tools this way:

- Granted: Read, Grep and Glob.
- Withheld: Write and Edit.

**The handoff.** Claude automatically delegates tasks to suitable subagents on the basis of their descriptions, and a user can also ask for a particular subagent explicitly. In this example, when the developer modifies code, Claude delegates quality and security review to the code-reviewer, without the risk of unintended code changes.

**The uses it illustrates.** Two of Anthropic's four recommended uses for subagents appear directly here. One is task specialization, which covers code review along with test generation and security audits. The other is tool restriction, which limits a subagent to safe operations such as read-only access. The remaining two are context management, where offloading specialized work keeps the main conversation focused, and parallel processing, where several subagents work on different aspects at the same time.